A client listing an organization's members through the Claude Compliance API gets three things from each response: the members themselves, whether any remain, and how to fetch them. The List organization users endpoint puts the members in an array named `data`. It signals remaining records with the boolean `has_more`. It supplies the token for the following request in `next_page`, a string that may also be null and that is sent back as the `page` query parameter.